**Q: Has Anthropic ever seen a Claude model score worse with an advisor than without one?**

Yes. On the Chartography benchmark, Claude Opus 5.5 at `low` effort ran as the executor (the model driving the loop) with Claude Fable 5.1 as its advisor. It consulted the advisor on just 1 of 300 tasks and scored 61.7, which was 7 points below Opus 5.5 alone at the same effort and beyond run-to-run noise. Cost was about the same.

The wider pattern held across Anthropic's measurements of the advisor tool, a beta feature: an advisor can help only when the executor consults it. Where the executor rarely or never consulted, the pairing scored within run-to-run noise of the executor alone, or lower.